The cim-builder skill in Anthropic's Investment Banking plugin defines two overview chapters for a Confidential Information Memorandum (CIM). The Company Overview covers history and founding story, mission and value proposition, products and services, business model and revenue streams, and key differentiators and competitive advantages. The Industry Overview covers market size and growth dynamics (TAM/SAM/SOM), key industry trends and tailwinds, the competitive landscape, the regulatory environment and barriers to entry.